An overnight job at a seed bank renames specimen records, and some mornings it is found sitting still halfway through. Its developer let the server evaluate tool calls and planned for only two results, a call going ahead or a call being refused.

There is a third. Under the `auto` permission policy in Claude Managed Agents, a call pauses when the server reaches no determination. It is then handled exactly like an `always_ask` call: the session pauses until the client sends a `user.tool_confirmation` event.

```json
{ "type": "user.tool_confirmation", "tool_use_id": "sevt_abc123", "result": "allow" }
```

The `tool_use_id` is the event ID of the triggering `agent.tool_use`, `agent.mcp_tool_use` or `agent.custom_tool_use` event. It has the form `sevt_...` and is not a `toolu_` ID. Sending `"result": "deny"` rejects the call instead. The job therefore needs code, or a person, ready to answer paused calls even though its policy is `auto`.